**`ChatAnthropic` in the Claude Cookbook LangChain RAG agent**

`ChatAnthropic`, imported from `langchain_anthropic`, is the class that connects the agent to Claude in the Claude Cookbook's Python tutorial "Claude RAG agents with LangChain v1" (published March 14, 2024, langchain-anthropic 0.1.4). The connection requires a Claude API key, held here in the variable `ANTHROPIC_API_KEY`:

```python
from langchain_anthropic import ChatAnthropic

# chat completion llm
llm = ChatAnthropic(
    ANTHROPIC_API_KEY=ANTHROPIC_API_KEY,
    model_name="claude-opus-5-5",  # change "opus" -> "sonnet" for speed
)
```

The comment on the model name suggests swapping "opus" for "sonnet" when speed matters.